# Worked example: moving from a work setup to a personal Max plan

Priya has a personal Max plan and wants Claude Code's Remote Control, so she can continue a session on her laptop from her phone. The laptop was earlier set up for Amazon Bedrock and for a Team organization's login.

Her first attempt returns "Remote Control is only available when using Claude via api.anthropic.com". Remote Control works only when the session talks directly to the Anthropic API. Amazon Bedrock, Google Cloud's Agent Platform, and Microsoft Foundry all fail this test, and so does an `ANTHROPIC_BASE_URL` aimed at a proxy or LLM gateway, whether or not she signs in with claude.ai. The message tells her the culprit is `CLAUDE_CODE_USE_BEDROCK`. Since she has an eligible claude.ai login, she clears it:

```bash
unset CLAUDE_CODE_USE_BEDROCK
```

She had also placed it under the `env` key in her settings, so she removes it there and restarts the session.

The next error is "Remote Control is disabled by your organization's policy". On Pro, Max, or Ultra, this happens when Claude Code is still signed in under a Team or Enterprise organization from a previous login and is checking that organization's policy. Running `/status` confirms that the Team organization is in use, so she signs in under her current plan:

```bash
claude auth logout
claude auth login
```

One similar-looking message would have called for a different response. "Couldn't verify your organization's Remote Control policy" says only that Claude Code hit an error reading the policy. For that one, she would retry with network access or run `claude doctor`.